**Decision guide: matching a need to a Claude Cowork feature**

Claude Cowork, where people collaborate with Claude on tasks, has several named features. This guide starts from what a person wants and points to the feature that fits.

| What you want | Claude Cowork feature |
|---|---|
| The same task done again and again | Scheduled recurring tasks |
| Order among many tasks | Projects |
| A browser inside Cowork | The built-in browser |
| Claude working on your own machine | Letting Claude use your computer |
| An artifact as part of your work in Cowork | Live artifacts |

**The work repeats.** If you find yourself asking for the same thing regularly, schedule it. Cowork lets users schedule recurring tasks.

**The task list has grown.** Projects are the Cowork feature for organizing tasks, so they are the place to look when the problem is arrangement and not repetition.

**The work calls for a browser.** Cowork includes one of its own, called the built-in browser.

**The work is on your computer.** In Cowork, you can let Claude use your computer. Keep this apart from the built-in browser when choosing: one feature concerns a browser that comes with Cowork, and the other concerns your own machine.

**You want an artifact.** Cowork supports live artifacts, which is the feature name to look for in that case.